**Comparison: three ways the AI Lawyer plugin reports back**

Three skills in the AI Lawyer plugin for Claude produce a report for the user: contract-review, legal-research and case-organization. Each skill handles one type of task, and these three differ in what they look at and in what they report.

| Skill | What it works on | What it reports |
|---|---|---|
| contract-review | A contract or other legal document kept in AI Lawyer | What it says, what is unusual and what is missing |
| legal-research | A legal question | The answer, its sources and its limits |
| case-organization | Cases in AI Lawyer | What a case holds |

The first two are told apart by their starting point. A contract review begins with a document, and the user asks to have it reviewed, checked, summarized or explained. Legal research begins with a question, such as what the law says, how a rule usually works, or what options exist in a legal situation.

The case-organization skill differs because reporting is only one of its jobs. It also changes how work is arranged, by creating a case for a matter, moving chats and documents into that case, and setting standing instructions.

Such changes fit the abilities that the Claude marketplace listing gives for the plugin as a whole. According to the listing, AI Lawyer is not limited to reading: it can also create, update and permanently delete authorized documents, conversations and cases. The listing further says that it can draft, revise and export agreements.